When the tax-prep skill in Anthropic's small-business plugin runs both of its modes, it does 1099 prep first and the quarterly estimate second. The reason given is that 1099 prep generates the action items with the earliest deadline. The skill also tells Claude to say where the number came from, as in its example: "This estimate is built on closed books through June 30, not the raw register."